While reviewing a pull request for a hotel concierge bot, a senior engineer spots a request that names a backup model in a `fallbacks` parameter. The author's aim is reasonable: have another Claude model take over a guest's question without extra application logic. The bot, however, calls Claude in Amazon Bedrock through the `bedrock-mantle` endpoint.

The `fallbacks` parameter is what turns on server-side fallback, and server-side fallback is not available on `bedrock-mantle`. The parameter should come out of the request.

The replacement is the client-side fallback pattern, in which the switch to another model happens on the caller's side instead of on the server. Both models need Bedrock-style IDs with the `anthropic.` prefix, for example `anthropic.claude-opus-4-8` and `anthropic.claude-sonnet-5`, each open to all Amazon Bedrock customers.